Amara's upload script for her finance team's add-on retries automatically on any server error. One run got a 503, tried again, and then failed with a 409 saying the name was already in use.

These are specific responses of the Create Plugin endpoint (`POST /v1/organizations/plugins`) in the Claude Enterprise Plugins API, reported in `error.details.error_code`. HTTP 503 with `registration_pending` means the Plugin and its version were stored, with their IDs in `details`, but are not yet usable in claude.ai. Retrying the create returns `plugin_name_taken`, so Amara should create a version on the stored Plugin, which completes it. HTTP 409 has two codes. `plugin_name_taken` means the name is already used in that marketplace. `skill_name_taken`, for the organization's library marketplace, means a skill shares its name with an organization skill that the API does not list. The fix is renaming the skill or removing the organization skill in claude.ai.